**One morning summary from many tools**

A useful morning summary may need to catch threads you never joined, cover whole conversation histories, and explain a dashboard number by pointing to the discussion behind it. Doing that calls for simultaneous access to messaging, task tools and dashboards. Claude has this access in Cowork, its workspace for connected tools, which makes Cowork the place to build a cross-tool daily briefing.